To make a wedding-toast writer look busy, its creator waits for Claude's full reply and then replays it letter by letter with a timer. Users still sit through the whole wait before the fake typing begins.

Streaming in the Claude API TypeScript SDK removes the need for the timer. `client.messages.stream` returns a stream of events that a `for await` loop reads as they arrive. Text travels in events of type `content_block_delta` whose `delta.type` is `text_delta`, and the fragment to display is `event.delta.text`. The stream also carries other event types, so the loop checks both fields before writing.

```typescript
const stream = client.messages.stream({
  model: "claude-opus-5-6",
  max_tokens: 64000,
  messages: [{ role: "user", content: "Write a story" }],
});

for await (const event of stream) {
  if (
    event.type === "content_block_delta" &&
    event.delta.type === "text_delta"
  ) {
    process.stdout.write(event.delta.text);
  }
}
```

The toast prompt goes in place of `"Write a story"`.